**Tutorial: a terminal client with a yes/no prompt for Claude Managed Agents (PHP SDK)**

Suppose a developer sits at a terminal and wants to watch an agent work, approving paused tool calls by hand. This script uses the PHP SDK's beta session API (1.0.0 or later; older versions need `type:` on most `::with()` calls) and an existing `$session`.

```php
use Anthropic\Beta\Sessions\Events\ManagedAgentsUserToolConfirmationEventParams;

function approve($event): bool {
    echo "\nAllow call {$event->id}? [y/N] ";
    return trim((string) fgets(STDIN)) === 'y';
}

$stream = $client->beta->sessions->events->streamStream(
    $session->id,
    requestOptions: ['transporter' => new GuzzleHttp\Client(['stream' => true])],
);
$client->beta->sessions->events->send($session->id, events: [
    ['type' => 'user.message', 'content' => [['type' => 'text', 'text' => 'Run the test suite']]],
]);

foreach ($stream as $event) {
    match ($event->type) {
        'agent.message' => array_walk(
            $event->content,
            static fn($block) => $block->type === 'text' ? print($block->text) : null,
        ),
        'agent.tool_use' => print("\n[Using tool: {$event->name}]\n"),
        'session.error' => printf("\n[Error: %s]", $event->error?->message ?? 'unknown'),
        default => null,
    };
    if (in_array($event->type, ['agent.tool_use', 'agent.mcp_tool_use'], true) && $event->evaluatedPermission === 'ask') {
        $client->beta->sessions->events->send($session->id, events: [
            ManagedAgentsUserToolConfirmationEventParams::with(
                result: approve($event) ? 'allow' : 'deny',
                toolUseID: $event->id,
            ),
        ]);
    }
    if ($event->type === 'session.status_idle' && $event->stopReason->type !== 'requires_action') {
        break;
    }
    if ($event->type === 'session.status_terminated') {
        break;
    }
}
$stream->close();
```

`streamStream()` opens the server-sent event stream, `foreach` reads it, and `close()` runs after the loop. `send()` appears twice with the same shape, the session ID first and then an `events` array: once for the `user.message`, and once for each confirmation.

The `match` decides what the developer sees. Agent text comes from the `text` blocks within an `agent.message` event's `content`. The tool's name comes from `$event->name` on `agent.tool_use`. An error prints its message, or `unknown` when none is available.

You write `approve()` yourself, and this version asks a person. A fixed rule of your own is the other option. If the script later runs with nobody present, the paused calls should be answered with `deny`.